`include_inherited` is an optional query parameter on the workspace list endpoint of the Rate Limits API, which is part of the Claude Admin API. The endpoint is `/v1/organizations/workspaces/{workspace_id}/rate_limits`. With `include_inherited=true`, a single request returns the limits that apply to the workspace: its own overrides together with the values it inherits from the organization. The default is `false`, in which case only overrides come back. Any value that isn't a boolean is rejected with a 400 error.